**We use a setup token for our Claude Enterprise MCP tunnel and haven't settled the inspection policy yet. Is there an image we'll rebuild either way?**

Yes, `tunnel-gateway`. With a setup token and a forward proxy that intercepts TLS, that image needs the proxy's CA certificate whether you exempt the tunnel client or inspect all connections. Only `tunnel-client` depends on the policy: it gets the CA when every connection is inspected, and not when the tunnel client is exempt.

Revoking the token doesn't change this. If the setup component created the CA of a running install, keep following the setup token rule after revocation, because a later setup run can fail when the forward proxy's CA is missing.